A developer building a clinic intake assistant handles US patient health information. He opens the Claude Console to find the healthcare agreement option and sees no card for it.

He needs HIPAA readiness, which is available on Claude Models on Google Cloud (Anthropic managed), the Claude API run by Anthropic and reached through a Google Cloud project. Enabling it in the Claude Console has three requirements:

* The organization has active negotiated pricing with Anthropic.
* The organization has no zero data retention (ZDR) arrangement.
* He opens the Claude Console with the `roles/claude.admin` role.

Timing may explain the missing card, since the **HIPAA compliance** card can take a day or more to appear after pricing takes effect. If the organization doesn't meet the requirements, or the card still doesn't show up, he should contact his Anthropic account representative or the Anthropic sales team.